Extended thinking is a Claude API setting that gives Claude a fixed thinking budget. A request turns it on with the thinking type `"enabled"` and sizes the budget with `budget_tokens`. The setting is deprecated and belongs to earlier models; its remaining purpose is to cover cases where adaptive thinking isn't available. Migrating away from it means taking requests that set `budget_tokens` and moving them to adaptive thinking and effort.